Hoping for a higher-quality answer by delegating the identical task in Claude Code will not pay off, and saving context space is now rarely needed either. What does help is review by something that has not seen your reasoning. That independent review, along with running work in parallel and moving noisy output out of the main conversation, is where subagents remain valuable. Budget for them accordingly, as every one of these uses spends additional tokens.